Yuki heard that Claude Code had a newer way of handling tasks and wanted to try it in an agent she had built with the Claude Agent SDK for TypeScript. She upgraded the package and searched for a matching option in her code, without finding a switch to flip.

The switch was an environment variable. Version 0.2.19 added `CLAUDE_CODE_ENABLE_TASKS`, and the notes for version 0.2.20 listed the same addition again. In those releases the new task system was opt-in, and a developer joined it by setting the variable to `true`:

```
CLAUDE_CODE_ENABLE_TASKS=true
```

Yuki confirmed that her SDK was at 0.2.19 or later and set the variable. The value given for this variable was the word `true`, so she used exactly that.